`end_turn` and `budget_reached` are two stop reasons that an idle child thread can have in Claude Managed Agents (beta), where a child thread is any thread other than the primary. Against a child thread that is idle with either one, a `user.interrupt` event is a no-op. A terminated thread is treated differently: an interrupt that names it returns a 400 error.